**Our local MCP server launches differently on Windows, Mac, and Linux. Do I need three separate entries in the Claude Desktop 3P admin console?**

Not for the launch settings. One MCP server entry in the Enterprise Admin Console can carry per-OS values for **Headers helper script**, **Environment helper script**, **Command**, and **Arguments**.

Enter the Windows value in the entry's own field. Next, click **macOS** under **Per operating system** in that same entry, and enter the whole macOS value in the field with the same name. Repeat under **Linux** for Linux devices.

**Client secret helper script** works differently: an entry holds only one path for it, so that case does need one entry per operating system.